To settle choices such as which companies a new slide should feature, or how technical it should be, before anything gets built, end the request by telling Claude to ask questions as needed. That instruction makes Claude hold off on generating the slide. It first reviews what the deck already says, works out the gaps, and puts its questions to the user. The slide comes once the replies are in, and it reflects them. This works when adding slides with Claude for PowerPoint.